Marcus owns a small gym and keeps getting surprised by what goes out: staff card purchases, wages, and the short-video ads his manager runs.

Anthropic's small-business plugin includes the business-pulse skill, which reads four spending sources, each only if connected:

- **Ramp:** company card spend for the week and the account balance, read-only.
- **Gusto:** the next payroll run date and amount, described as the week's biggest cash commitment.
- **Expensify:** last week's card spend and any expenses missing receipts, read-only, so that spending surprises surface before the month-end scramble.
- **TikTok Ads:** last week's ad spend, results and cost per result, so that paid spend shows up next to the sales it claims to drive.

With these connected, Marcus sees outgoing money on the same one-page snapshot as his sales.